Recording input usage from only the opening event of a web search stream can understate it. In an example Claude Messages API request to `claude-opus-5-6` with the web search tool enabled, the count at the start was 2679 and the count at the close was 10682. The smaller value came from the `usage` object inside the `message_start` event's message. The larger value, reported after the search and the answer had streamed, was the `input_tokens` field in the `usage` object of the final `message_delta` event.